# Design note: outbound network traffic from a Claude Code dev container

**Goal.** Limit egress, meaning outbound traffic, from the team's dev container to the domains that the work requires.

**What Claude Code contacts.** Its connections fall into two groups. The inference and authentication domains belong on the allowlist. The telemetry and error reporting connections are optional and can be disabled.

**Turning off the optional traffic.** Environment variables meant for every Claude Code session in the container go in `containerEnv` in `devcontainer.json`. This block opts out of telemetry and error reporting and prevents auto-updating after install:

```json
"containerEnv": {
  "CLAUDE_CODE_DISABLE_NONESSENTIAL_TRAFFIC": "1",
  "DISABLE_AUTOUPDATER": "1"
}
```

The first variable has a cost. It disables feature-flag evaluation as well, so sessions in the container cannot use Remote Control or the other features that depend on fetching feature flags.

**MCP servers extend the list.** Servers for the container are defined at project scope, in a `.mcp.json` file at the repository root, which is checked in beside the dev container configuration. Each remote server's domain has to be added to the network allowlist. Local stdio servers have a different requirement: the binaries they depend on are installed in the Dockerfile.

**Enforcing the allowlist.** The reference dev container in the `anthropics/claude-code` repository ships `init-firewall.sh`, a script that restricts outbound traffic to the destinations it allows. A firewall inside a container needs extra permissions, so the reference grants the `NET_ADMIN` and `NET_RAW` capabilities through `runArgs`. Claude Code itself needs neither the script nor those capabilities. A team with its own network controls can omit both.